`client.beta.vaults` manages beta Managed Agents vaults in the Anthropic TypeScript SDK with six methods. The `create` and `list` methods use POST and GET on `/v1/vaults`. The `retrieve`, `update` and `delete` methods use GET, POST and DELETE on `/v1/vaults/{vault_id}`, and `archive` posts to `/v1/vaults/{vault_id}/archive`. Those last four take `vaultID` as their first argument.

```
client.beta.vaults.create({ ...params }) -> BetaManagedAgentsVault
client.beta.vaults.list({ ...params }) -> BetaManagedAgentsVaultsPageCursor
client.beta.vaults.retrieve(vaultID, { ...params }) -> BetaManagedAgentsVault
client.beta.vaults.update(vaultID, { ...params }) -> BetaManagedAgentsVault
client.beta.vaults.delete(vaultID, { ...params }) -> BetaManagedAgentsDeletedVault
client.beta.vaults.archive(vaultID, { ...params }) -> BetaManagedAgentsVault
```